Writing a fresh eval runner may be unnecessary, since a project built on the Claude API can already contain a runner or wrapper that saves each case's transcript, `model`, `usage` and grade. A search of the codebase comes first. After that, the developer needs to know that the eval functions and what its output looks like, and either one trial run or a recent results file provides the basis. These preparations are part of the opening step of `/claude-api hillclimb`, the loop that tunes an app against its eval.